`messages[i..j] replaced by 1 message(s)` in `prefix_diff.py` output identifies `compaction_summary` (kind `blocks_replaced`), a preserved-thinking break on the Claude API. Older turns were exchanged in place for a shorter summary while the tail stayed, so the tail's `thinking` blocks follow altered history. Typical Python code combines `summarize(messages[:-k])` with `messages[-k:]`. Trust the kind and the attribution lines over the pattern word here: depending on how much was removed, the API's diagnosis header may call the same code path `tail_kept`, `compaction_summary` or `unknown`.